**Refused `$.agent.spawn` in Claude Code mods**

`$.agent.spawn` is the Claude Code mods API call that starts a subagent. When the call is refused, it resolves with `{ deny: '<reason>' }` and starts no subagent. After the user stops a running turn, such as with Esc or **Stop**, it's refused until the user's next input, a handling that requires Claude Code v2.1.304 or later. The resolved JavaScript value in that case is:

```javascript
{ deny: 'the session was stopped and nobody has sent input since' }
```